HIPAA readiness extends beyond the first-party Claude API to three cloud offerings, on differing terms. For Claude Platform on AWS, and likewise for Claude Models on Google Cloud (Anthropic managed), it applies to those eligible features that the platform supports. Claude in Microsoft Foundry counts as an eligible service when you meet the HIPAA readiness requirements for Microsoft Foundry. HIPAA readiness is Anthropic's arrangement for organizations that handle protected health information (PHI).